A data engineer at a logistics company on Claude's Enterprise plan has been asked to load per-person Claude usage and cost into the company warehouse, but he has no credential for it.

He needs a key for the Claude Enterprise Analytics API, which returns per-user engagement, usage, and cost reports across Claude surfaces, including Claude Code. The setup belongs to a Primary Owner of the organization, who does the following:

1. Opens **Organization settings > API** at claude.ai/admin-settings/api-access.
2. Turns on the **Analytics API** toggle.
3. Creates a key with the `read:analytics` scope.

Unless the engineer is a Primary Owner himself, he should send these steps to one. The API is an Enterprise plan feature, and the Teams plan doesn't offer it.